**SDK reference: expressing the `auto` policy for Claude Managed Agents**

The `auto` permission policy has the server evaluate each tool call that a Managed Agents agent makes. On the wire it is `{"type": "auto"}`. How you write it depends on the SDK language.

**Python, TypeScript, Ruby.** Use the JSON shape directly, as an untyped dict, object literal or hash. An older Python or TypeScript release may fail to type-check the value, because type support begins with the release that adds it. The API itself accepts the value regardless.

**Go, Java, PHP, C#.** These typed SDKs have a dedicated type, each from a minimum version:

| SDK | From version | Code |
|---|---|---|
| Go | 1.72.0 | `OfAuto: &anthropic.BetaManagedAgentsAutoPolicyParam{}` in the `PermissionPolicy` union |
| Java | 2.63.0 | `.permissionPolicy(BetaManagedAgentsAutoPolicy.builder().build())` |
| PHP | 0.48.0 | `permissionPolicy: BetaManagedAgentsAutoPolicy::with()` |
| C# | 12.48.0 | `PermissionPolicy = new BetaManagedAgentsAutoPolicy()` |

On an earlier release, either upgrade or build the request with cURL or `ant`. For such a request, the raw JSON for an MCP server's tools has two parts. Declare the server in the agent's `mcp_servers` array:

```json
{ "type": "url", "name": "github", "url": "https://mcp.example.com/github" }
```

Then add a matching toolset to `tools`:

```json
{
  "type": "mcp_toolset",
  "mcp_server_name": "github",
  "default_config": { "permission_policy": { "type": "auto" } }
}
```

The value of `mcp_server_name` repeats the `name` given in the declaration. Keep in mind that an `mcp_toolset` defaults to `always_ask`. Switching it to `auto` lets calls to a third-party service run with no one reviewing them, so make the change only when the user asks for fewer approvals.